**Empty dates, future dates and zero values compared**

Three kinds of field value mislead a skill in similar ways, according to the "Absent is not zero" file of Anthropic's Small Business plugin. In each, a defect in the data gets mistaken for a fact about the business, and the confident answer that results conceals the problem, so nobody sees a reason to check it.

| Value | Wrong reading | What was true | Prescribed handling |
|---|---|---|---|
| Activity date absent on a deal | Deal is fresh, pipeline is clean | Never touched by anyone | Rank above the oldest date and name it differently |
| Reply timestamp in the future | Hottest lead in the pipeline | Corrupt record, no recent contact | Treat as empty |
| Revenue of `0.0` | Company earns nothing | Data provider has no figure | Report as unknown when zero is implausible |

The two date cases fail in opposite directions. An empty date makes a record vanish: date comparisons silently exclude empty fields, so the records in the most trouble fall out of the list that was built to find them. The file's phrase is "Empty is not fresh," since a never-touched record is the worst case and not the healthiest. A future date makes a record prominent: recency scoring, which ranks records by how recent they are, reads it as maximally recent and lifts the bad record to the top. Skills are therefore told to compare each date against today before scoring it.

The zero case calls for a judgment of plausibility. The file says most APIs conflate zero with absent, so a `0.0` revenue, an empty date or a `null` count has two possible meanings. A company with no revenue is rare, whereas a data provider lacking a figure is common.